**Two caching needs in a long-running agent**

A coding agent on the Claude API resends a costly, unchanging system prompt on every step, and it also builds up a message history that lengthens as it works. The first needs a read point that stays usable whatever occurs further down in `messages`. The second needs a breakpoint that follows the end of the conversation. One explicit `cache_control` marker on the final block of the static system prefix meets the first need. Automatic caching, the top-level `cache_control` field, meets the second wherever it is available. Using both is the robust combination for agent loops.